Rewriting a `system` prompt, changing the `tools` on a request, or removing old content from a conversation can each appear in a plan to lower Claude API costs. All three trigger an extra reference check. On models that run the preserved-thinking check, a client-side edit of earlier turns invalidates later thinking. A plan from `/claude-api cost-optimize` that contains any of these three kinds of edit must be built with Anthropic's Preserved thinking page fetched.